Append-only is the rule for Claude Haiku 5.5 conversations whose thinking blocks are sent back in later requests. It means adding new turns at the end and leaving every earlier turn untouched. The reason is that changing an earlier turn invalidates the thinking blocks, a breaking change from Claude Haiku 4.5. The requirement applies to applications that send thinking blocks back.